Marta maintains a tax-question chatbot that she built on the Claude API some time ago. Every request reserves a fixed number of tokens for Claude to reason before it answers, and she wonders whether to copy that pattern into her new bookkeeping assistant.

The pattern is extended thinking: thinking type `"enabled"` with a fixed thinking budget set in `budget_tokens`. It is a deprecated setting for earlier models, and its remaining place is where adaptive thinking isn't available, as on Claude Opus 4.5 and Claude Haiku 4.5.

For the new assistant, if it runs on a model that has adaptive thinking, such as Claude Opus 4.6 or Claude Sonnet 4.6, Marta should use adaptive thinking and effort. The old chatbot has the same path ahead of it: requests that set `budget_tokens` migrate to adaptive thinking and effort.